**Retrieve a Memory Version on Claude Platform on AWS**

On Claude Platform on AWS, the beta Retrieve a Memory Version endpoint, which returns one entry from a memory's history, is reached at a regional `aws-external-anthropic` host. The curl request is signed with `--aws-sigv4`, supplies AWS credentials through `--user` and a session token header, and names the workspace:

```bash
curl https://aws-external-anthropic.$AWS_REGION.api.aws/v1/memory_stores/$MEMORY_STORE_ID/memory_versions/$MEMORY_VERSION_ID \
    -H 'anthropic-version: 2026-10-21' \
    -H 'anthropic-beta: agent-memory-2026-07-22' \
    --aws-sigv4 "aws:amz:$AWS_REGION:aws-external-anthropic" \
    --user "$AWS_ACCESS_KEY_ID:$AWS_SECRET_ACCESS_KEY" \
    -H "x-amz-security-token: $AWS_SESSION_TOKEN" \
    -H "anthropic-workspace-id: $ANTHROPIC_AWS_WORKSPACE_ID"
```